**The `bedrock_workspaces` endpoint for EFS user profiles**

`POST /v1/user_profiles/{profile_id}/providers/aws/bedrock_workspaces` links an Amazon Bedrock project to the user profile that identifies an Enterprise Frontier Safeguards (EFS) end customer to Anthropic. This beta endpoint takes the header `anthropic-beta: user-profiles-bedrock-workspaces-2026-10-21` and a credential belonging to an Organization Admin. In the body, `workspace_arn` is the project's ARN exactly as AWS returned it, and `application_token` is the project's token from AWS. Success returns an ID starting with `bewo_`.

```json
{
  "workspace_arn": "arn:aws:bedrock:us-east-1:123456789012:project/proj_abc123def456",
  "application_token": "<application token>"
}
```